An analytics assistant for a retail chain uses the Claude API's `code_execution` tool, which Anthropic runs on its servers, to work through sales questions. Whenever a response comes back with `stop_reason: "pause_turn"`, the developer's retry handler throws it away and sends the original question again.

That handler leaves out the piece that lets Claude resume. A `pause_turn` stop reason appears when the server-side tool loop reaches its iteration limit while Claude is still working, so the task is not yet complete. The way to continue has three steps:

1. Keep the paused response.
2. Add it to the conversation after the messages already sent.
3. Re-send the whole conversation, paused response included.

Given the paused response in the conversation, Claude picks the analysis up where it left off.